**File tool refuses to write `/mnt/memory/notes.txt`**

*The directory is writable, I checked permissions. Why does my self-hosted agent get refused?*

The path is outside any store directory. In a self-hosted Claude Managed Agents sandbox (memory stores in beta), each attached store has its own folder, such as `/mnt/memory/user-preferences/`. Other paths under `/mnt/memory/` are not scratch space, and the worker's file tools refuse to write to them.

Switching to a shell command is not a workaround. Whatever a shell command puts there is never synced to any memory store. If the note should become a memory, have the agent write it inside a store's directory. If it is throwaway data, keep it out of `/mnt/memory/`.